Printing a large file, returning a long stream of stdout or stderr, or reporting a failure such as `bash: nonexistentcommand: command not found` all put more text in front of Claude, and that text takes tokens. In the Claude API, these are the variable costs of the bash tool, the client tool through which Claude asks an application to run shell commands. They are additional to the input tokens that the tool's definition adds to the request.